"Where's the ID everyone mentions?" writes a developer of a marina bulletin generator. He switched the safeguards setting on from a script, saw no questions, and has nothing approved to send.

Setup left him a manual step. On Claude Platform, the whole-application path of Enterprise Frontier Safeguards (EFS) needs one approved user profile, and his application has none. Two routes lead to the same instruction: the Claude Console never asked about end users, or EFS was turned on with the Admin API, as his script did. Either way, he creates an `application` user profile himself and then requests EFS approval for it.

The request goes to his Anthropic account team, or to the Anthropic sales team if he has none. This path assumes that his company holds the key and bucket and answers No about its end users.